A company that resells Claude to insurance firms has enabled extra protections in one workspace. An engineer routes a newly signed insurer's traffic there, and some requests are refused.

That workspace has Enterprise Frontier Safeguards (EFS) on, and the insurer hasn't been onboarded. On Claude Platform, onboarding asks Anthropic to approve the customer's user profile, the record that represents that customer, for EFS. Anthropic can refuse the customer's requests in a workspace with EFS on until the approval arrives.

The standard flow opens with three steps:

1. Check that the insurer is eligible.
2. Create the insurer's user profile and mark it as eligible.
3. Wait for Anthropic to approve it.

The engineer should pull the insurer's traffic out of that workspace and work through these steps in order.